**Can I get a before-and-after of an artifact's view and edit permissions? I'd like to alert when something becomes public or publicly editable.**

The `claude_artifact_sharing_updated` activity in the Compliance API feed (`GET /v1/compliance/activities`) reports two axes. For reading, `previous_mode` and `new_mode` take the values `owner`, `users`, `org` or `public`, where `public` means anyone on the internet. For writing, `previous_write_mode` and `new_write_mode` take `owner`, `users` or `org`. The write axis has no `public` value, so a "publicly editable" alert has nothing to match on in those fields. For the read alert, check whether `new_mode` is `public` while `previous_mode` was something else. All four fields are optional and can be null.